The maker of a 3D-printing design assistant is about to start identifying each workshop it serves on its Claude API requests. A developer pauses the rollout with two questions: will per-token costs move, and will Anthropic begin charging the workshops separately?

The feature being adopted is the user profile, which lets Anthropic tell one end customer's requests apart from the rest of an organization's traffic on Claude Platform. By themselves, user profiles alter neither billing nor pricing. Creating a profile for each workshop with `POST /v1/user_profiles` and sending the `uprof_` ID on that workshop's requests leaves both as they were.

One connection to billing does exist. A platform that uses Linked billing identifies the customer to bill through the user profile. If the company uses Linked billing, each workshop's profile serves that second purpose along with request attribution.